Evidence from your evals is the condition for running Claude Sonnet 5.5 at either of its two highest settings: without a measured quality gain, skip `xhigh` and `max`. For a job that is neither agentic nor sensitive to latency, the level to try first is `high`. When users are waiting on replies, as in chat, try `medium` or `low` first. These five levels belong to the effort parameter, which trades thoroughness against token efficiency and appears as `output_config.effort` in the Messages API.